**The `--plugin-dir` flag in Claude Code**

`--plugin-dir` starts a Claude Code session with a plugin loaded from your working copy. A plugin is a folder that packages skills, MCP connectors, commands and agents, and the flag takes the path to that folder:

```bash
claude --plugin-dir ./expense-reports
```

Inside the session, each skill shows up with the plugin's name as a prefix. The `file-expense` skill of the `expense-reports` plugin appears as `/expense-reports:file-expense`. Running `/mcp` displays the connection state of the MCP server that the plugin bundles.